During a cleanup, a developer at a board-game publisher nearly deletes the word `host` from every converted Anthropic event, reasoning that the records describe people and services, not machines. The word has to stay.

In the Open Cybersecurity Schema Framework (OCSF), a profile is an optional attribute set, and `host` is the profile that carries `actor`. Anthropic's OCSF 1.6.0 mapping for Security posture activities from the Compliance API fills `actor`, so it adds `host` to `metadata.profiles`. No activity field supplies that entry; the pipeline adds it. The kind of actor is preserved separately by copying `actor.type` unchanged to `unmapped.actor.type`:

```json
{
  "metadata": { "profiles": ["host"] },
  "unmapped": { "actor": { "type": "user_actor" } }
}
```

The mapping refers to two actor types, `user_actor` and `system_actor`.